**Per-task entries in the Claude Cookbook tool evaluation report**

The Claude Cookbook "Tool evaluation" notebook, published September 10, 2025, is a Python example in which agents independently run tasks from an evaluation file and a report records the results. Every task gets its own entry. It lists the Prompt, the Ground Truth Response (the expected answer), the agent's Actual Response, a Correct mark of ✅ or ❌, the Duration in seconds and the Tool Calls. The entry closes with the agent's Summary of its steps and its Feedback on the tools it used.